**Two departures from the standard AWS KMS guide**

Following Anthropic's AWS KMS guide exactly as written isn't enough when the key is for a platform's Enterprise Frontier Safeguards (EFS) setup on Claude Platform. First, leave out any restriction to specific workspaces. Second, make the key policy match on both the platform's organization UUID and the customer's user profile ID, filled in for the placeholders here:

```json
"StringEquals": {
  "kms:EncryptionContext:anthropic:org_uuid": ["<ORGANIZATION_UUID>"],
  "kms:EncryptionContext:anthropic:user_profile_id": ["<USER_PROFILE_ID>"]
}
```

This goes in place of the guide's own `StringEquals` block.